Someone who wants early feedback on a Model Context Protocol idea can start the conversation in a GitHub Issue, though doing so is not required. The issue does not hold the authoritative proposal text: that is the SEP markdown file in `seps/`, and the issue should point to it after a pull request has been opened. These legacy considerations are part of SEP-1850, PR-Based SEP Workflow, dated 2025-11-20, which has Final status and captures the design at the time it was accepted.